How many tools an application has decides when they should enter a Claude API conversation on preserved-thinking models like Sonnet 5.5+, where edits to the tool set invalidate earlier reasoning. With hundreds of integrations, most never used, the ones not yet enabled are left out until the turn each becomes available. With four known tools, all four are listed up front and the saved array is resent exactly on every request; any that might not be ready is marked `defer_loading: true`. That up-front listing of unready tools does not apply if the tool search tool is in the request, since search can call deferred tools.